**Bold text in a Slack announcement is `**bold**` like regular Markdown, right?**

No. The `draft-announcement` command in the partner-built Slack plugin (GitHub repository anthropics/knowledge-work-plugins) tells Claude to use Slack's own formatting syntax, called mrkdwn, and it rules out the double-asterisk form `**bold**` explicitly. Emphasis takes single asterisks. The command gives three mrkdwn forms:

```
*bold*
_italic_
>
```

The first, `*bold*`, is for emphasis. The second, `_italic_` with underscores, is for secondary emphasis. The third, `>`, is for callouts. An announcement composed by this command should mark its emphasized words with one asterisk on each side.